Every time a podcast network's show-notes writer needs a different voice for a one-off holiday special, the developer clones the whole assistant definition, tweaks a line and forgets to clean up the copy. Claude Managed Agents has a third form of the session's `agent` parameter for this case: `{type: "agent_with_overrides", id, version?, ...}`. It starts from the stored agent and overrides `model`, `system`, `tools`, `mcp_servers` or `skills` for that session only.

```ts
// TypeScript SDK
const session = await client.beta.sessions.create({
  agent: {
    type: "agent_with_overrides",
    id: agent.id,
    system: "Write show notes in a festive, playful voice.",
  },
  environment_id: environmentId,
});
```

The `version` field is optional in this form, so it is omitted above. Since the override belongs to this one session, other sessions that reference the same agent continue to use its stored configuration.